A tutor named Marguerite works with two students in the same week. One is six weeks into law school and still struggles to pull apart a judicial opinion. The other is in his final year and studying for the bar exam. She asks whether they should be writing case summaries of the same length.

The law-student plugin in Anthropic's claude-for-legal repository says no. Its `/case-brief` skill, which helps students write case briefs (memory aids for what a case does), sets depth by stage of law school. A 1L, or first-year student, who is still learning to read cases gets fuller briefs. A 3L, or third-year student, doing bar prep gets rules only.

For Marguerite's first student, that means more complete briefs. For her second, the brief narrows to the rule, which the skill describes as the portable takeaway a student would put in an outline.